When a user takes an action, the interface should acknowledge it, and when something fails, the interface should tell the user what to do. A builder reviewing AI-generated work checks for both behaviors. Claude Academy's "AI Fluency for Builders" course combines them into one question in the lesson "Discernment for user experience", where the criterion is called Feedback & Error Handling.